Questions like "how do expenses work", "what's our PTO policy" or "can I work remotely from another country" are listed as triggers in Anthropic's human-resources plugin, as is any plain-language question on benefits, travel, leave or handbook rules. The skill they trigger is policy-lookup. A user can also call it explicitly, with a topic such as PTO, benefits, travel or expenses in place of `$ARGUMENTS`:

```
/policy-lookup $ARGUMENTS
```